While writing a streaming chat widget, Marek assumed that every content block would deliver at least one incremental piece of data between opening and closing. His parser then logged an "empty block" error at the very moment one model declined and another continued the answer.

Nothing was lost. With the beta Messages API (`POST /v1/messages`), the point where one model's output gives way to the next is marked by a content block of `type: "fallback"`. For streaming, it is treated like a server-tool content block: it arrives through the standard `content_block_start` / `content_block_stop` pair and carries no deltas.

Marek should change the parser so that a `fallback` block is accepted when `content_block_stop` follows `content_block_start` with nothing in between, and so that it does not wait for deltas before handling the block.